**Decision guide: is "Building with the Claude API" the right course for you?**

"Building with the Claude API" is a Claude Academy course about the full spectrum of working with Anthropic models through the Claude API. Its subjects are prompting, tool use, retrieval-augmented generation (RAG), agents, the Model Context Protocol (MCP) and production patterns. Four questions settle whether it fits.

*Are you putting Claude into software?* The intended learner is a software engineer who needs to integrate Claude into a production application. A chatbot, an automation tool and an AI-powered feature all count, and the course teaches the implementation patterns that such work calls for.

*Do you meet the three prerequisites?* You should be proficient in Python programming, have basic knowledge of handling JSON data, and have access to an Anthropic API key. Note the difference in level: Python calls for proficiency, while basic knowledge is enough for JSON. An engineer who writes Python daily but has no API key has one item left to arrange before starting.

*Can you spare the time?* The course runs 9 hours and consists of 67 lessons and 8 quizzes. It offers a completion badge.

*Does the timing work?* Claude Academy marks this course as retiring soon. Someone who intends to spread the 9 hours over a long period, or to recommend the course to future colleagues, should weigh that notice first. The course page carries a "What replaces it" item next to the retirement notice.

If you answer yes to the first three questions and can accept the coming retirement, the course matches your situation.